Native GitHub branch protection should stay in place on a branch that gates agent-authored pull requests. Two settings are advised there: requiring at least 1 approving review from a person with write access, and turning on "Dismiss stale pull request approvals when new commits are pushed". On top of these, the workflow file `examples/agent-approval-check.yml` goes into `.github/workflows/`, and `agent-approval-check` joins the branch's required status checks. That completes the setup of Agent Approval Check from anthropics/claude-code-action, which is meant to complement branch protection.